**Q: Steps for building a skill, start to finish?**

Anthropic's financial-services repository includes a skill-creator skill that sets out six steps:

1. Understand the skill with concrete examples.
2. Plan reusable skill contents, meaning scripts, references and assets.
3. Initialize the skill by running init_skill.py.
4. Edit the skill by implementing resources and writing SKILL.md.
5. Package the skill by running package_skill.py.
6. Iterate based on real usage.

The guide says to follow these steps in order. A step should be skipped only if there is a clear reason why it is not applicable.